**I'd like Claude to run a scheduled routine in our Slack channel using my own connected accounts. That works with personal connectors, doesn't it?**

It doesn't. Personal connectors in Claude Tag, the tools a member has connected to their own Claude account, don't run unattended. Scheduled routines, and anything Claude starts on its own, use the connectors an admin attached to the channel. Anthropic's advice is to use those shared connectors for two kinds of tools: the ones needed for unattended actions, and the ones needed for actions the entire channel relies on. Your personal connectors serve requests that you make yourself in the channel.